The names to avoid for an Agent Skill fall into recognizable groups. Vague names include `helper`, `utils` and `tools`. Overly generic names include `documents`, `data` and `files`. Names with reserved words include `anthropic-helper` and `claude-tools`, and these break a rule of the `name` field in the `SKILL.md` frontmatter, which cannot contain `anthropic` or `claude`. A name such as `processing-pdfs` stays clear of all three groups, because it describes a specific activity and uses no reserved word.